**Q: When Claude's computer use toolset gives me a click coordinate, what is it relative to? I can't find where to set width and height.**

There is nowhere to set them, because the `computer_toolset_20260801` entry on the Claude API takes no display dimensions. It takes no `name` either:

```json
{
  "tools": [{ "type": "computer_toolset_20260801" }]
}
```

Coordinates are expressed in the pixel space of the screenshots your application returns. During computer use, Claude receives those screenshots and issues mouse and keyboard actions, so a coordinate refers to a pixel position in the image you sent back. The screenshot itself is the frame of reference, and the tool declaration carries no screen size.